Every morning at nine, a call center's supervisors all open the same wallboard, which lists agent sessions from a self-hosted Claude Managed Agents server. On busy days the page spins for about a minute and then shows an error. The developer's workaround is to retry instantly in a loop.

List requests can time out under load. The self-hosted server holds such a request for up to 60 seconds and then returns a `529` error. The response says when to come back: retry after the time in the `retry-after-ms` header, instead of retrying immediately.

Two changes reduce the load itself. The wallboard can request smaller pages, and it can send fewer requests at once, for example by fetching the list once and sharing it among supervisors.